**Fast mode and the starting model of new Claude Code sessions**

Fast mode, Claude Code's faster and more expensive configuration, changes which model some new sessions open on. On the Anthropic API, subscription plans included, a terminal, VS Code, or Agent SDK session whose account default model or saved `opus` alias points to Opus 5.6 starts on Opus 5.5 at fast mode pricing when fast mode is on. This continues until the user selects Opus 5.6. Background sessions are the exception: they make no such switch, and Opus 5.6 runs in them at standard speed.